**My project is a public GitHub repo and I have zero budget. Someone told me GitHub has free security scanners that are actually worth turning on. Is that so?**

Yes, according to Anthropic. In "Preparing your security program for AI-accelerated offense," Anthropic names three GitHub tools, Dependabot, secret scanning and CodeQL, and says they are free for public repositories. It adds that they catch a meaningful share of what enterprise security tools catch and that enabling them takes minutes. Turning on your code host's free security tooling is one of four steps Anthropic recommends for small organizations, solo developers and open-source maintainers who lack a security team.